**Sessions as stateful resources**

A session in Claude Managed Agents (beta) is a stateful resource, and its transcript persists until you delete it. The product is not eligible for zero data retention (ZDR), with a single exception for self-hosted Managed Agents under Legacy ZDR. Two habits are recommended for retention: copy the events you want to keep into your own logs, and delete each session once you no longer need it.